# Chat thread: a Helm change to an MCP tunnel stalls

*From an operations channel at a Claude Enterprise organization.*

**Ines:** Setup failed with `this release runs chart 2.x, and this is chart 3.x`. I used the address with `tunnel` in it.

**Kofi:** That address is chart 3. Do you want to move now?

**Ines:** Not this week.

**Kofi:** Then use the chart address with `mcp-tunnel`, and leave `tunnel.connectTokenSecret` out of your values.

**Ines:** Our install has a different name, though.

**Kofi:** The install name makes no difference. Chart 2 comes from the `mcp-tunnel` address. When you're ready for chart 3, follow "Upgrading from research preview" with a new `values.yaml`. The tunnel's page in claude.ai has no **Connect tokens** section, which marks a research preview tunnel and points to the same procedure. The current troubleshooting steps apply to such a tunnel only on release 3.0.0 or later.

*A week later, during the upgrade.*

**Ines:** Now there's a 401 after `registering certificate`. New token?

**Kofi:** First see whether the forward proxy removes the `anthropic-beta` header. If so, make it pass the header.

**Ines:** It passes. I think I stored a connect token.

**Kofi:** That explains it. Setup wants a valid setup token, and a connect token or Developer API key gets a 401. Run setup with a new token, and make sure that it's for this tunnel, or you'll see 404 `Tunnel not found` with a correct ID.

**Ines:** What else could the proxy cause?

**Kofi:** A 404 with another message means checking the header and using images that passed release verification. For `certificate signed by unknown authority`, start at "Choose what the forward proxy inspects" and pick the failed-setup case at **Continue the deployment**.